**Q: My understanding is that a Managed Agents run isn't tied to a single sandbox staying alive the whole time. Correct?**

Correct. In Claude Managed Agents, the harness (which calls Claude) is kept separate from the sandbox (where the agent's code runs), and Anthropic names three consequences of that separation. First, an agent doesn't depend on one sandbox surviving its whole run. Second, sandboxes start only when a tool needs them. Third, session history lives outside the sandbox as an event log. Anthropic presents the split as a security principle, calling the harness the brain and the sandbox the hands, and describes these three effects as things the separation also provides.